**XML tags in content-heavy Claude prompts**

XML tags are paired markers, an opening tag such as `<data>` and a closing tag such as `</data>`, placed around a piece of text in a prompt. They are a simple way to give structure and clarity to a prompt for Claude. Their value shows up when a prompt carries a lot of content, because Claude can sometimes struggle to work out which pieces of text belong together or what each part is meant to represent. The technique is especially helpful when large amounts of data are interpolated, meaning inserted into a prompt template from variables.